A hill-climb's headline number is the change in test score between the baseline (the Claude-powered app before tuning) and the winner (the version that scored best on test). In `/claude-api hillclimb`, the loop that runs an eval, changes the code and reruns, both scores already exist from the per-round runs. The optional three-way split is the exception, since its held-back test slice is run at the end. If the eval cases were never divided into train and test, the delta over the whole set is reported instead and must carry the label **directional**.